A developer at a small architecture firm has built an assistant that answers questions about the office style guide. Every time someone asks, the model first has to call a "fetch the guide" function, wait for the result, and only then answer. The guide barely changes, and the extra round trip feels wasteful.

Resources in MCP (Model Context Protocol) fit this case. A resource is data that an MCP server exposes so the application can place it directly in a prompt, with no tool call needed to reach it. The developer exposes the style guide as a resource on the MCP server, has the MCP client read it, and puts the returned text into the prompt sent to Claude. This is a more efficient way to provide context to AI models like Claude, because the information is already present when the model starts working.